A researcher who wants Claude to work from published biomedical studies, for instance to understand how an experiment was run or to decide which papers merit a closer read, needs Claude to reach the literature itself. More than 36 million biomedical citations sit in a database kept by the U.S. National Library of Medicine, and Claude reaches them through a remote connector. That tool is the PubMed connector, which opens abstracts and full papers to Claude for pulling out key findings and weighing novelty and applicability.